**Changing the Agent Proxy's address**

An address change on Claude Code's self-hosted Agent Proxy calls for work on the runners, which connect to the proxy at that address. Repeat the procedure that points runners at the Agent Proxy, and do it with a certificate that names the new address. Both parts are needed: the runners are pointed at the proxy again, and the certificate in use carries the address that the proxy has now.